An agent built with the TypeScript Agent SDK may run in a permission mode that skips per-action prompts while connected to several MCP servers, one of which should stay under review. The session's mode doesn't have to change for that: one server can be held to a stricter mode by name. The `Query` method for this is `setMcpPermissionModeOverride(serverName, mode)` in `@anthropic-ai/claude-agent-sdk`. Like `setModel()` and `setPermissionMode()`, it is limited to streaming input mode, and the minimum release is TypeScript SDK v0.3.187.